The Operations plugin is a business operations plugin published in Anthropic's GitHub repository anthropics/knowledge-work-plugins. It was designed primarily for Cowork, Anthropic's agentic desktop application, but it also works in Claude Code. Its README names six areas that it helps with: vendor management, process documentation, change management, capacity planning, compliance tracking and resource planning. The plugin is described as working with any ops team.